**Before, During and Ahead: Stages of Claude Adoption at Palo Alto Networks**

The Palo Alto Networks customer case study describes the cybersecurity company's use of Claude on Google Cloud in stages that run from analysis to expectations about the future.

**Before any AI solution was evaluated.** Engineers mapped the whole software delivery process. They found that initial development consumed 30-35% of developer time and produced the most critical issues, and this finding directed the AI work toward early development stages.

**At the time of the case study.** The number of developers onboarded stood at 2,500. The company was also already pioneering an AI post-processing system that uses Claude to improve code quality and security in CI/CD, meaning continuous integration and continuous delivery. That system makes three changes automatically: it improves variable names, adds code comments for readability and generates unit tests.

**The months that were to follow.** Palo Alto Networks was ramping up to 3,500 developers.

**The longer view.** Gunjan Patel, Director of Engineering, and his team were mapping out how AI will reshape development processes that have remained unchanged for decades. Patel said: "Software development lifecycle was designed before the AI era, and our CEO's hypothesis is that it's going to change. We probably won't have all these stages and complicated software development processes." The prediction of change is presented as the CEO's hypothesis, and Patel qualified the disappearance of the stages with "probably."